**`_browser_state` and `browserState`: the basis for approvals**

`_browser_state`, a method in the Claude Python SDK, and `browserState`, a constructor option in the TypeScript SDK, produce the state report for the beta browser toolset. Whichever report came last is the one an approval relies on. Nothing freezes the page at that moment: it can change afterward, and the SDK runs the approved call with no second look at the page. An approval thus reflects the page as reported, which may differ from the page the call acts on.